**I'm writing an internal guide that covers both Claude's Messages API and Claude Managed Agents. Can I give one set of instructions for choosing the inference region?**

You'll need two, because the products share the name `inference_geo` but accept it in different places. The setting controls where model inference runs, and its values are `"us"` and `"global"`.

* **Messages API:** add `inference_geo` to each `POST /v1/messages` request, or set a default for the workspace (`default_inference_geo`).
* **Managed Agents:** pin `inference_geo` in the agent's model configuration, which fixes the geography serving model requests for sessions that run that agent. An individual session can override the pin at session creation.

Add a platform note to your guide as well: on Claude Models on Google Cloud (Anthropic managed), the workspace's inference geo settings can't be configured, and data residency covers only the Messages API.